**Q: Wrote my session wrapper. How do I tell the runner to use it?**

Give the path when you start the runner. For Claude Code self-hosted environments (public beta, Team and Enterprise plans), there are two ways to point the runner at a wrapper script, the executable it starts in place of the Claude Code binary: the `--exec-path` flag or the `SELF_HOSTED_RUNNER_EXEC_PATH` environment variable. With the flag, the command looks like this:

```bash
claude self-hosted-runner --environment-secret-file /etc/claude/environment-secret --base-dir '<writable-dir>' --exec-path /etc/claude/session-wrapper.sh
```

Here `<writable-dir>` is a placeholder to replace with your own base directory, and `/etc/claude/session-wrapper.sh` is the wrapper's location on the runner host.